**`processing_status` on a Claude message batch**

`processing_status` is the field that reports whether a batch submitted to Anthropic's Message Batches API is still being processed. The Claude Cookbook's Python example from October 8, 2024 showed two values. Right after creation through `client.beta.messages.batches.create`, the batch's status was `in_progress`. It stayed that way through three status checks while its four requests were processing, and it changed to `ended` when processing finished.

```text
Status: in_progress
Status: in_progress
Status: in_progress
Status: ended
```